**Claude Cookbooks and the Developer Console as learning tools**

The Claude Cookbooks are interactive Jupyter notebooks, and the Developer Console offers a prompt generator tool. Together they were the two interactive ways to learn Claude's capabilities named by a reference answer in the evaluation set of the Claude Cookbook retrieval augmented generation guide, published July 2, 2024. One route is notebook-based and the other runs through the console's prompt generator. The pairing reflects how these resources were described at that date.